Two kinds of update to a Claude Tag bundle credential have to carry the secret: adding a host, and changing any setting inside `auth`. Credentials are how Claude calls a service without seeing its secret, and you update one with `POST /bundles/{bundle_id}/credentials/{id}` under `https://api.anthropic.com/v1/organizations/claude_tag`. This API is in beta and open to organizations on a Claude Enterprise plan. Reading a credential doesn't return its secret, so your system has to supply it. Omit it from one of those updates and the API responds with the code `credential_auth_required`; resend the request with the secret included.